By default, a refusal to use message threads (beta) on the Claude Messages API reaches application code as a `thread_unsupported_request` error. An organization with HIPAA readiness enabled is one case where threads are refused. The SDK thread helper can keep the chat going by sending that turn and later ones without `thread`. The option that enables this is `unsupportedRequestBehavior` in TypeScript, written `unsupported_request_behavior="continue_unthreaded"` in Python.

```typescript
const thread = client.beta.messages.thread({
  model: "claude-opus-5-6",
  max_tokens: 16000,
  system: "You are a cooking tutor.",
  unsupportedRequestBehavior: "continue_unthreaded",
});
```